**Q: Giving the sandbox access to `/var/run/docker.sock` should be harmless since the commands are still sandboxed, right? TypeScript Agent SDK on macOS.**

It is far from harmless. The `allowUnixSockets` field of `SandboxNetworkConfig`, the `network` object in the TypeScript Agent SDK's `sandbox` option, lists the Unix socket paths that processes can access. It is a `string[]`, defaults to `[]`, and is macOS only.

A socket on that list can grant access to system services that reach outside the sandbox. Allowing `/var/run/docker.sock` effectively grants full host system access through the Docker API, which bypasses sandbox isolation. Allow only the Unix sockets that are strictly necessary, and understand the security implications of each one before you add it.